**Q: I manage customer accounts, and I'm hoping Claude with Cora connected could tell me which ones look shaky and also draft my review documents. Is that the kind of thing it does?**

Yes, both uses appear in Cora's Claude Marketplace listing. With the Cora plugin connected to Claude, you can ask which accounts are at risk this quarter and what to do about them, so the question covers recommended action as well as identification. For documents, the listing names four outputs: QBR (quarterly business review) summaries, prep docs, account briefs and dashboards. Cora says that these are generated from live data.